**Finding out which cookies Anthropic websites set**

A person who wants to know what a cookie on an Anthropic website does can check the brief descriptions in the Anthropic Privacy Center's cookie tables, bearing in mind that Anthropic may revise them from time to time. For the reasoning behind cookie use, meaning how and why cookies are used, the Cookie Policy goes further. Each listed cookie falls under one of three headings: Necessary, Analytics or Marketing.